**Serving one document's text, with an error for unknown IDs**

A Model Context Protocol (MCP) server that returns individual documents has to accept an ID and deal with IDs it doesn't have. The following MCP Python SDK code does both, where `docs` holds each document's text under its ID:

```python
@mcp.resource("docs://documents/{doc_id}", mime_type="text/plain")
def fetch_doc(doc_id: str) -> str:
    if doc_id not in docs:
        raise ValueError(f"Doc with id {doc_id} not found")
    return docs[doc_id]
```

Missing documents produce a `ValueError`, while existing ones come back as plain text. The `{doc_id}` parameter in the URI is what makes this a templated resource.